**After a bulk config change, every connector on our Claude Enterprise MCP tunnel stopped working, including old ones. We went from 97 routes to 104. Related?**

The route count is enough to explain it. With more than 100 routes, the tunnel client can't connect, and none of its routes work. The limit doesn't drop only the entries past the hundredth; the 97 routes that worked before fail along with the seven new ones.

Bring the number of routes (the lines that map a name to an internal server) down to 100 or fewer, then apply the change to the running tunnel stack. Counting the existing routes before each addition keeps you from crossing the limit again.